# Decision guide: where should a warm clone live?

Operators of Claude Code self-hosted environments (public beta on Team and Enterprise plans) can give a runner, the process that executes cloud sessions, a ready-made git clone. It can live in three places.

| Location | Fits when | Condition |
|---|---|---|
| Runner image | You want fresh containers with no reused disk | The clone is built into the image at the runner's clone path |
| Persistent volume as `--base-dir` | A runner serves one user | The runner is pre-locked with `--lock-to-account` |
| Outside `--base-dir` | The clone has its own path | `--repository-folder` at `--capacity 1` |

**Do the runners serve Claude Tag channel sessions?** Then rule out the persistent volume, because a runner pre-locked to one account never picks those sessions up.

**Is the clone outside the base directory?** Pass its real path:

```
--capacity 1 --repository-folder acme/api=/volumes/warm/api
```

The runner resets the clone's tracked files for every session. Each runner needs a copy of its own, at the same path on all runners. Either start each runner on a fresh copy or, in a fixed fleet, pre-lock it with `--lock-to-account`.

**Do the runners sit behind a self-hosted Agent Proxy?** Check three settings: no `--use-anthropic-git-proxy`, `--capacity 1`, and `--drain-grace-sec` above its default of `0`. With all three, a runner starting its next session deletes an HTTPS clone in `--base-dir`, untracked files and operator-supplied clones included, and clones again through the proxy. Keep your clone by moving it outside `--base-dir` and using `--repository-folder`, and have sessions push their work before they end.

**Will leftovers matter?** Whenever a runner at `--capacity 1` keeps its clone, the reset leaves untracked files alone. Whatever the locked owner's earlier sessions created there is still present for the next one.